To let an owner check what is queued in HubSpot, Claude calls `GET /marketing/v3/social/posts?status=SCHEDULED`, surfaces the list of posts, and supplies a link straight to the campaign view. The campaign itself was created earlier with `POST /marketing/v3/campaigns`, which took its name and its start/end dates from the calendar. Both requests are steps in Stage 5 of canva-creator, one of the skills in Anthropic's small-business plugin.